A message from Anthropic lands in the inbox of Elena, operations lead at a company running a pen-pal style chat app for kids on Anthropic's API. It asks the company to implement the safety recommendations for products serving minors. With a release deadline close, a colleague suggests leaving the request unanswered for now.

Elena should know what is at stake. Anthropic's guidelines for organizations serving minors name two situations that may lead to suspension or termination of the organization's account. One is failing to implement the recommendations when Anthropic requests it. The other is a continued high violation rate, which is a separate ground. The company should therefore put the recommended safeguards in place, including tailored safety features such as content moderation and monitoring, and also make sure that its violation rate does not stay high.